**Identity without authority: what a Claude sign-in proves**

Authentication answers the question of who a person is, and authorization answers what an app may do in that person's name. Signing in with Claude, a Beta Service whose endpoints, parameters and behavior can change, answers the first question.

The feature runs on Claude Platform OAuth and follows OpenID Connect (OIDC), an identity protocol in which a provider vouches for a user. Anthropic plays the part of the OpenID provider. Every sign-in is an authorization code flow protected with Proof Key for Code Exchange (PKCE), and its end product is a signed ID token that the app receives.

What goes into that token is put before the user first. Claude's approval page names the app and lists its request: an identifier for the account and, when the app has asked for them, the email address and name. After approval, the browser is sent back to the developer's server. The user's Claude credentials are never passed to the app.

A request limited to those details has a low entry bar. A person who belongs to no Claude organization can complete it, unless the app is limited to the developer's organization.

Approval also grants little. Suppose a note-taking app summarizes notes with Claude and lets people log in with their Claude account. A user who approves the login has not allowed the app to use Claude on their behalf, and has not allowed it to bill them. If the company wants customers to pay for the Claude usage in the product, it needs Linked billing, which is a separate feature.